**Q: Am I remembering correctly that the Anthropic employee who built a weekly issue report with Claude Tag said it would've taken her a week by hand?**

Yes, at least a week. Steph Soderborg of Anthropic's product strategy and operations team estimated that combing through, analyzing, and synthesizing that much information would have taken her at least a week of full-time work, or would never have gotten done. The report covered product problems that enterprise customers had raised in the previous week. With Claude Tag, Anthropic's product for working with Claude in chat tools like Slack, she took a few minutes to shape her request while Claude worked in the background. The figure is her own estimate, reported in Anthropic's August 28, 2026 article.